**Session budgets cannot be added after the fact**

A session budget is the cap on spend for one Claude Managed Agents (beta) session, and two rules restrict when it can be applied. A session created without a budget cannot receive one later. A session whose cap has been removed cannot be given a new cap. An existing cap can be changed or removed, but removal is final for that session. Decide on a budget each time you create a session.